Noor moderates content for a writing app. A set of messages that Anthropic flagged landed on her desk, and she judged each one separately before forming an overall view. She assumes the overall result will be worked out from her individual judgments, or at least rejected if the two contradict each other.

Neither assumption is safe with Respond to Review Case, the beta Claude API endpoint that closes a compliance review case. Noor states the conclusion on the case as a whole herself, in the `determination` body parameter. It takes `"violation"`, meaning the messages violated a policy, or `"no_violation"`, meaning they violated no policy:

```json
{
  "determination": "no_violation"
}
```

Her per-message judgments go in the optional `verdicts` array, and Anthropic doesn't check `determination` against them. If Noor wants the two to agree, she compares them before sending, since only the first response counts.